During intake for a new engagement, Sofia chose a confidentiality level above standard, and she wonders where to write down what that choice means for her colleagues. The privacy-legal plugin in Anthropic's claude-for-legal repository offers three levels for a matter: standard, heightened and clean-team. The last section of its `matter.md` template, "Notes on confidentiality", is where the explanation goes:

```markdown
## Notes on confidentiality

[If heightened or clean-team, describe why. Who may see matter files. Whether cross-matter context is permissible even if globally on.]
```

Sofia records three things there. She states why the matter is heightened or clean-team, names who may see its files, and says whether cross-matter context is permissible for it. That last point refers to the practice-wide `Cross-matter context:` flag, which governs reading across matter folders; the note addresses this matter even when that flag is globally on.